**The code execution tool and uploaded datasets**

The code execution tool is where a dataset goes when Claude should analyze it rather than read it as text. Two steps get the data there. First, upload the dataset through the Claude Files API and keep the `id` from the response. Second, reference that ID in the Messages API request with a `container_upload` content block, the block type meant for data analysis and visualization:

```json
{
  "type": "container_upload",
  "file_id": "file_011CNha8iCJcU1wXNR6q4V8w"
}
```